# Decision guide: stopping a scheduled deployment

A scheduled deployment in Claude Managed Agents (beta) starts agent sessions on a cron schedule. Several actions look as though they would stop it, and their effects differ. Code is shown for the Python SDK.

**You expect to resume later: pause.** Calling `client.beta.deployments.pause(deployment.id)` silences scheduled triggers from then on and marks the deployment with a `paused_reason` of `{"type": "manual"}`. Pausing leaves running sessions alone, and the `run` endpoint can still start a manual run.

**The job is finished for good: archive.** Calling `client.beta.deployments.archive(deployment.id)` ends the schedule permanently. An archived deployment cannot be changed afterward, so choose pause if you may want to edit it again.

**You are removing the agent itself: expect the deployment to go with it.** The timing depends on how the agent is removed.

| Action on the agent | When the deployment is archived | Deployment run recorded? |
| --- | --- | --- |
| Archive | As part of the same operation | No |
| Delete | At the next scheduled trigger, which finds the agent missing | No |

A deployment run is the record of a trigger attempt. Since neither case writes one, the run history will not explain why the schedule ended.

**You are removing a person's access: that alone may not stop anything.** On Claude Models on Google Cloud (Anthropic managed), revoking the Google Cloud access of whoever created a deployment leaves the deployment running. Pause or archive it explicitly to stop it.